# Specification: the event buffer behind a driver's state report

**Scope.** This applies to a custom driver for the beta browser toolset in the Anthropic TypeScript SDK, with Python names in parentheses. The SDK calls `browserState` (`_browser_state`) to learn the browser's tabs and recent events, so the driver collects events between reports.

**Buffer contents.** Four kinds of event go into `state_changes`, each covering the time since the last report: opened tabs, download events, refused navigations and dismissed native dialogs.

**Entry shapes.**

| Event | TypeScript | Python |
| --- | --- | --- |
| The driver's request hook blocked a navigation | `{ type: "navigation_refused" }` | `anthropic.tools.browser.BetaNavigationRefused()` |
| The driver dismissed a native dialog | `{ type: "dialog_dismissed", kind, message }` | `anthropic.tools.browser.BetaDialogDismissed(kind=..., message=...)` |

Record one entry per occurrence.

**Rendering.** These two kinds aren't API state changes, so the SDK presents them to Claude as text outside the `browser_state` block. Four refused navigations become one line with no URL. Five dismissed dialogs become three lines, one for each of the first three, plus a count for the other two.

**Tabs.** The report names every open tab, and exactly one is active when any is open. A member that takes a `tab_id` acts on that tab. The API's own limits on the report apply as well.

**Text hygiene.** Two buffered strings reach Claude with local paths intact: a dialog's message and a failed download's error. The SDK likewise doesn't hide paths in a member's error text or in the line that an action such as `left_click` returns. A `ToolError` from a URL policy, file policy or `confirm` callable is delivered as written, so keep local paths out of it.